An audit tool for a car-wash chain's loyalty chatbot compares the project IDs seen in API traffic with the list that Claude Platform returns. One ID appears in traffic daily but never in the list, so the tool flags it as unknown.

The unknown ID belongs to the organization's default workspace. API responses carry its `wrkspc_` ID in the `anthropic-workspace-id` response header, but List Workspaces leaves the default workspace out unless the call passes this parameter:

```
include_default=true
```

With that added, the list includes the default workspace and the comparison matches. The tool can also look the ID up directly, because Get Workspace accepts it. Update Workspace accepts the ID as well, with one exception: it rejects a new name for the default workspace.